**Why Claude on Amazon Bedrock needs the whole conversation every time**

A chat interface makes it look as if the model remembers what was said a moment ago. With Claude on Amazon Bedrock, that memory has to come from your application. Bedrock and Claude store no messages: the requests you send are not kept, the responses you receive are not kept either, and every API call is completely independent of the others.

Consider a short exchange. A user asks "What's 1+1?" and Claude answers that it is 2. The user then types "And 3 more?", expecting 5. If your program sends only that second message, Claude sees three words with nothing before them. It will do its best to respond, but the answer won't make sense, because the earlier question and its result are missing from the request.

A multi-turn conversation, meaning one in which later messages depend on earlier ones, therefore puts two duties on your code. It must maintain a list of all messages itself, and it must provide that entire list with each follow-up request.

The list covers both sides of the dialogue: what the user wrote and what Claude replied, the latter recorded under the assistant role. For the arithmetic example, the second request carries three messages:

| Role | Text |
|---|---|
| user | What's 1 + 1? |
| assistant | 1 + 1 is 2. |
| user | And 3 more? |

Given this history, Claude can understand that "3 more" is to be added to the previous result of 2, and it can reply "3 + 2 is 5".